**Annotated listing: the three exits and one wait inside `handle`**

Anthropic's sample Python handler for webhook-triggered self-hosted workers in Claude Managed Agents (beta) fits its request logic in one coroutine. Here `client` is an `anthropic.AsyncAnthropic` instance, `run_queued_work()` processes the work queue, and `inflight` is a set of running tasks.

```python
async def handle(raw: bytes, headers: dict[str, str]) -> tuple[dict[str, str], int]:  # A
    try:
        event = client.beta.webhooks.unwrap(raw.decode(), headers=headers)  # B
    except standardwebhooks.WebhookVerificationError:
        return {"error": "signature verification failed"}, 401
    if event.data.type != "session.status_run_started":  # C
        return {"status": "ignored"}, 200
    task = asyncio.create_task(run_queued_work())
    inflight.add(task)
    task.add_done_callback(inflight.discard)
    try:
        await asyncio.shield(task)  # D
    except asyncio.CancelledError:
        return {"status": "shutting down"}, 503
    return {"status": "ok"}, 200
```

**A.** The inputs are the unparsed request bytes and the headers. Every return value pairs a response body with an HTTP status code.

**B.** Verification comes first. A delivery that fails it receives 401, and no task exists yet at that point. The exception class lives in `standardwebhooks`, which the `anthropic[webhooks]` extra installs.

**C.** A verified event can still be the wrong kind. Anything except `session.status_run_started` is acknowledged with 200 and `ignored`, and the queue is left alone.

**D.** The response is held until the queued work ends, and only then is `ok` returned. The shield separates the work from the HTTP request: a delivery that drops or times out can't cancel the work item. When the wait raises `asyncio.CancelledError`, the third early exit returns 503 with `shutting down`.